A user of Anthropic's Commercial Counsel plugin who asks "what playbook updates are pending", or says "review playbook proposals", is making the kind of request one particular skill is written for. The same skill fits when the playbook-monitor agent has surfaced proposals, or when someone wants to go through deviation-driven changes to the playbook. In the `commercial-legal` plugin of the anthropics/claude-for-legal repository, that skill is `review-proposals`.